Modifiers are words added to an instruction to ask for more quality and detail. When you migrate prompts from earlier generations to current Claude models (including Claude 4.6 and later models and Claude Haiku 4.5), framing instructions with modifiers can improve the output.

A bare instruction:

```text
Create an analytics dashboard
```

The same instruction with modifiers:

```text
Create an analytics dashboard. Include as many relevant features and interactions as possible. Go beyond the basics to create a fully-featured implementation.
```